Timing matters when you check a test on a Docker Compose install of a Claude Enterprise MCP tunnel. Have a terminal ready on the Linux host before the member makes the tool call in claude.ai, because the check looks back only 2 minutes. Wait longer and the call's entry falls outside the window. The check searches the log of the stack's proxy service, `mcp-proxy`, for completed requests:

```bash
docker compose logs --since 2m mcp-proxy | grep "request completed"
```